Some Claude SDKs let you reject a tool call from the loop of the beta tool runner, the helper that normally executes tools for you. You look at the call in the message the runner yields, supply that assistant message plus a `tool_result` for each call, and keep the turn count limited. The technique is called a take-over. PHP does it as follows, where `$toolResults` covers every call:

```php
$runner->pushMessages(['role' => 'assistant', 'content' => $message->content], ['role' => 'user', 'content' => $toolResults])
```